**Question:** What is PeakVI, and what does it do?

**Answer:** PeakVI is a deep generative model for single-cell ATAC-seq (scATAC-seq) data, available in the scvi-tools Python package as `scvi.model.PEAKVI`. The PeakVI reference in the scvi-tools skill of Anthropic's Bio-Research plugin lists four capabilities. The model treats accessibility as binary, so each peak is either open or closed. It handles batch effects when the data comes from several samples. It provides a latent representation of the cells that can be used for clustering. It also enables differential accessibility analysis, which compares peak accessibility between groups of cells such as clusters or conditions. The reference begins with these imports:

```python
import scvi
import scanpy as sc
import numpy as np
import anndata as ad
```